# Troubleshooting: the background-task list is wrong

These entries apply to TypeScript Agent SDK hosts that track background tasks with the `background_tasks_changed` system message (`SDKBackgroundTasksChangedMessage`, Claude Code v2.1.203 or later).

**Finished tasks never leave the list.** The host probably adds a task on `task_started` and removes it on `task_notification`, so one lost event leaves a stale row. Assign the `tasks` array of each `background_tasks_changed` message to the cache instead. That array is the complete live set, and the next membership change repairs whatever was missed.

**Tasks from before a restart are still displayed.** The SDK sends no `background_tasks_changed` message at startup, so nothing arrives to clear the old entries. Empty the set yourself whenever the session's CLI process starts or restarts, then let the next change in membership repopulate it.

**The list stays out of date after a dropped connection.** Send the running session a repeated `initialize` control request, for example with `reinitialize()` after the transport gap. Claude Code follows its response with a snapshot of the current live set, and it does so even when the set is empty. If no snapshot appears, check the version: before Agent SDK v0.3.239, Claude Code sent none after a repeated `initialize`.

**Messages arrive in an order the code didn't expect.** Only one ordering relative to per-task events is guaranteed. When a task ends, its `task_updated` and `task_notification` messages come before the `background_tasks_changed` message that drops it. Any other ordering between this message and the per-task events is unspecified, so remove logic that assumes, for instance, that `task_started` comes first.